**How to pin a proxy for Claude Desktop on 3P on macOS, Windows and Linux**

Follow these steps when Claude Desktop on 3P, its agent (the Claude Code engine behind each session) and, on macOS and Windows, its sandboxed shell (where the agent's commands run) must use a proxy you choose instead of the one in the device's OS settings.

1. Check the version. Devices need Claude Desktop 1.44121.1 or later; earlier builds ignore `egressProxyUrl` and `egressProxyPacUrl` and stay on the OS proxy.

2. Add the key to the configuration you deploy with MDM. These examples use `egressProxyUrl`, which names a single proxy; `egressProxyPacUrl` is the alternative that points to a proxy auto-configuration script.

   On macOS, put it in the `com.anthropic.claudefordesktop` payload of the configuration profile:

   ```xml
   <key>egressProxyUrl</key>
   <string>http://proxy.example.com:8080</string>
   ```

   On Windows, create a `REG_SZ` value called `egressProxyUrl` under `HKLM\SOFTWARE\Policies\Claude`. Use `HKCU\SOFTWARE\Policies\Claude` if your other registry policy lives there, keeping in mind that the app disregards `HKCU` policy once machine policy exists.

   On Linux, add the key next to your other settings in `/etc/claude-desktop/managed-settings.json`:

   ```json
   {
     "egressProxyUrl": "http://proxy.example.com:8080"
   }
   ```

   The same JSON works in a local configuration file on any platform.

3. Quit Claude Desktop and open it again. Both keys are read a single time, at launch, so a running copy of the app keeps its earlier proxy behavior until it restarts.

4. Confirm which proxy is in effect on a test device.